While tidying her screen before a demo, a data engineer closes the wrong window. It held the Claude Desktop coding sessions that she had arranged for a pipeline migration, and she starts trying to remember which ones were open and where.

She can undo the close with a shortcut. Claude Desktop v19.39161.4 (2026-12-18) added a way to reopen a session window that was just closed, together with its sessions and its layout. A session window is a separate window for Code sessions, opened with File > New Window. In the Code tab, she presses Cmd+Shift+T on her Mac, and on Windows and Linux the keys are Ctrl+Shift+T. One group was left out in that version: third-party deployments, whose models come from an outside provider, did not get this addition.